How can you confirm that the copy of zero data retention reached the new organization for your staff's use of Claude? Switch to it in the Claude Console and reload https://platform.claude.com/data-controls/retention. The copy is complete when the value under **Policy for new workspaces** has changed from **Anthropic managed** to **Legacy ZDR**. If the value never changes, your Anthropic account team is the contact. This check belongs to setting up the Enterprise Frontier Safeguards (EFS) beta for an internal organization.